Kwame consults for two companies. The same curl command that changes an event notification address succeeds for the first client and returns `404` for the second. He has checked the beta header twice, and it is present in both.

The likely difference lies with the organizations, not his command. Anthropic turns on organization webhook endpoints, the Claude API beta for webhook endpoints owned by a whole organization, separately for each organization. Until the second client's organization has it on, requests to `POST /v1/organizations/webhooks/{webhook_endpoint_id}` return `404`.

A missing `anthropic-beta: webhooks-2026-10-07` header produces the identical status, so Kwame was right to rule that out first. Rewriting the request body will not help; access has to be turned on by Anthropic. Organizations with HIPAA readiness enabled cannot get the feature at all.